**Configuration review: the Keycloak client for a Managed Agents deployment**

An administrator submitted the settings below for the Keycloak client that represents a self-hosted Claude Managed Agents deployment. The realm, `tickets`, accepts the workload authorization grants that the deployment signs.

| Setting | Submitted value |
| --- | --- |
| Client ID | The deployment's issuer URL |
| **Client authentication** | On |
| Flows | **JWT Authorization Grant** only |
| **Credentials** | **Signed JWT** |
| **Client scopes** | `basic`, `roles`, `web-origins` |
| **Full scope allowed** | On |
| **Custom audience mapping** | Not set |
| Client policy | None |

**Client ID.** This must change, because the ID may not equal the deployment's issuer URL. Authentication, the single flow and **Signed JWT** are correct. Confirm too that the deployment's identity provider is allowed on the client and that the **Keys** tab holds the key set as a **JSON Web Key Set**.

**Client scopes.** Of the scopes that come with the client, only `basic` stays. The leftover `roles` and `web-origins` sit on the second page of the list, so page forward and remove both. Open the client's dedicated scope and disable **Full scope allowed**.

**Audience.** The **Advanced** tab needs a **Custom audience mapping** that goes from the deployment's provider to the issuer URL of the realm, for example `https://keycloak.example.com/realms/tickets`.

**Claim enforcement.** Keycloak ignores `typ`, so the realm has to require `platform`, a claim found only in grants. Add a client profile whose `jwt-claim-enforcer` executor permits only `managed_agents` for that claim. The profile is put into effect through a client policy that lists the provider in its `identity-provider-alias` condition.